**Q: Atlan Analytics Agent plugin for Claude: which skills come with it?**

Six skills are included in Atlan's Analytics Agent plugin:

- `accuracy-check` scores your agent on questions with known answers.
- `analytics-ask` answers data questions.
- `analytics-build` sets up, resumes or hands off metrics on your data.
- `analytics-demo` guides a demo with sample data, metrics and dashboards.
- `analytics-toolkit` holds the shared commands that the other skills call for.
- `eval-generation` writes the eval set, the list of questions with known answers used to test the agent.

All six appear under "What's included" on the plugin's Claude marketplace listing.